An improved conversion rate for completed federal tax filings is one of the outcomes that Anthropic reports in a financial services case study. The improvement was observed after Claude began powering the federal tax explanations that customers read in TurboTax. The company that made the observation was Intuit, which had integrated Claude into its AI financial assistant.